**`us-east5` is preselected, so decide on a region first**

`us-east5` is already chosen when you connect a Google Cloud bucket for customer-owned storage in Enterprise Frontier Safeguards (beta), and you can keep it or pick a different region. Alongside it you give the project's number and a new bucket name that probably isn't taken. Review all three carefully: once you click **Continue**, changing one requires deleting the storage destination (the Claude Console's term for its record of the bucket) and connecting it anew. These fields belong to the Console's **Connect storage** dialog.